Correlating a federated authentication attempt with its Anthropic API request takes the request identifier, a value like "req_01HXZ4K7M9P2QR5T8V6W3Y1N0B". In the Claude Compliance API, a `platform_federated_authentication` activity can supply it as `request_id`, which is optional and may be null. The same activity can also show what the token exchange involved: a list of `{type, id}` objects, each giving a resource's kind and identifier, found in the optional array named `resources`.